# Choosing a Privilege Posture in the claude-for-legal `/chronology` Skill

Every run of the `/chronology` skill in Anthropic's claude-for-legal repository (litigation-legal plugin) begins at Step 0, the privilege gate. The skill instructs Claude not to extract events for the timeline until you pick one of three postures. This guide sets out what each choice assumes and what follows from it.

**Have you already screened every document? Choose A, "All sources cleared."** Claude is told to extract without privilege flags. The output is in a discovery-ready posture, and it is still marked work product.

**Is the set mixed, or has screening not happened yet? Choose B, "Mixed or not yet screened."** Extraction goes ahead, and each entry receives a `priv` flag with one of three values:

- `ok` marks an entry drawn from clearly non-privileged material.
- `flag` marks an entry drawn from potentially privileged material: attorney-client, work product or common interest.
- `review` marks an entry whose source is unclear.

Flagged entries are visually marked in the output. The Statement-of-Facts variant of the chronology filters them out by default.

**Do you want screening finished before anything is extracted? Choose C, "Abort — screen first."** The skill pauses. You screen the documents, then return and re-run it.

Whichever posture you select, the skill has it written into the chronology header in a field with three possible values:

```
privilege_posture: A-cleared | B-mixed | C-aborted
```

A brief rationale is recorded as well when the choice is B or C. The skill asks for that note only for those two postures.